Port 8787 on localhost is where a developer finds the browser page for typing test messages to a Claude Code session, unless `FAKECHAT_PORT` has been set to change the port. The address is announced at startup on stderr in this form:

```
fakechat: http://localhost:8787
```

This line comes from the server of the fakechat plugin in the `claude-plugins-official` marketplace, and the next step is to open the URL and start typing.